To make clear what intellectual property license comes with work contributed to the claude-tag-plugins project, its owner and manager, Anthropic, PBC, needs a signature on file from every Contributor. That signature indicates acceptance of the license terms. The document that each Contributor signs is kept in the anthropics/claude-tag-plugins repository on GitHub as CLA.md and is titled the Individual Contributor License Agreement, version 2.2.